The CI job at a real estate listings company reviews the organization's API keys each week. Its author has started writing code to swap the runner's identity JWT for an Anthropic admin credential and renew it on a timer.

Workload identity federation in the Anthropic SDKs and the `ant` CLI already does this. Once a human has created a federation rule with `oauth_scope: org:admin` in the Claude Console, targeting a service account whose `organization_role` is `admin`, the job sets these variables:

```bash
export ANTHROPIC_FEDERATION_RULE_ID=fdrl_...       # the org:admin rule
export ANTHROPIC_ORGANIZATION_ID=<org-uuid>
export ANTHROPIC_SERVICE_ACCOUNT_ID=svac_...       # optional: the rule's target service account
export ANTHROPIC_IDENTITY_TOKEN_FILE=/path/to/jwt  # or ANTHROPIC_IDENTITY_TOKEN
```

The job constructs the client with no arguments and calls the Admin API as usual. The SDK or CLI performs the token exchange automatically and refreshes before expiry. By default a JWT with a `jti` claim is accepted once, so the job still writes a fresh one before each new process and each refresh.